A communications officer at a small charity has been trying an AI tool on her own and wonders how such an experiment becomes something the whole organization adopts. At Montgomery County Food Bank in Texas, it began with someone in a similar role. Jay Martin, Marketing and Communications Manager, was an early adopter of Claude. When Claude Opus 4 arrived, he saw capability climbing quickly and told President and CEO Scott Burns, and the food bank signed up for a nonprofit license. Martin described the appeal this way: "It felt like having a coworker I could explain the mission of the food bank to and not have to re-explain." The Claude customer case study lists the food bank's product as Claude for Nonprofits.